An Enterprise admin is preparing Claude Science (beta) for a dozen researchers, and she doesn't want a required switch to change Claude for the sales staff too.

That switch is **Chat and Cowork unified**. Turning it on gives it to everyone with a User, Admin, or Owner role, even people who don't use Claude Science. To leave members out on Enterprise, she acts beforehand. She gives those members a custom role with the features they need, sets their role to **Custom**, and checks that none of their custom roles includes **Chat and Cowork unified**.

When ready, she goes to **Organization settings > Capabilities**, makes sure **Cloud code execution and file creation** is on, and then turns on **Chat and Cowork unified**. If a list of custom roles appears, she unchecks any that shouldn't get it.